**Switching off next-step proposals for every engineer**

Ingrid administers Claude Code for an engineering department. To trim background model requests, she wants no one's session to propose a next prompt after each reply. She turned the option off centrally, yet one engineer brought it back from his own shell.

The feature is prompt suggestions, and disabling it across an organization takes two entries in Claude Code's managed settings:

1. Set `promptSuggestionEnabled` to `false`.
2. Under the managed `env` key, set `CLAUDE_CODE_ENABLE_PROMPT_SUGGESTION` to `false`.

Ingrid had done only the first. The `CLAUDE_CODE_ENABLE_PROMPT_SUGGESTION` environment variable takes precedence over the `promptSuggestionEnabled` setting, which explains how the engineer got suggestions back. With the variable also set to `false` under the managed `env` key, users can't re-enable suggestions with an environment variable of their own.